**Decision guide: which AWS offering for a Claude application that sends images?**

Claude is reachable on AWS in three ways: Claude Platform on AWS, Amazon Bedrock, and Amazon Bedrock (bedrock-runtime). All three support image input (vision) for every Claude model, but they treat images differently. Three questions separate them.

*How does the application supply images?* If it passes links to hosted images, or uploads once with the Files API and reuses the returned `file_id`, Claude Platform on AWS is the fit, because it carries no base64-only restriction. Both Bedrock offerings take nothing except base64 sources, meaning the encoded image bytes sit inside the request body.

*How large are the images?* On Amazon Bedrock the Messages API caps each image at 5 MB, measured after base64 encoding, and allows a lower total request size. Amazon Bedrock (bedrock-runtime) applies those same two limits to its Messages API. Photos whose encoded form exceeds 5 MB must be reduced before they are sent to either one.

*Does the application use Claude Managed Agents?* Claude Platform on AWS supports vision in Managed Agents for all models. Amazon Bedrock does as well, provided that the agent receives base64 sources. On Amazon Bedrock (bedrock-runtime), vision is offered through the Messages API.

| Offering | Image sources | Vision offered through |
| --- | --- | --- |
| Claude Platform on AWS | Not restricted to base64 | Messages API, Managed Agents |
| Amazon Bedrock | base64 only | Messages API, Managed Agents |
| Amazon Bedrock (bedrock-runtime) | base64 only | Messages API |